**Q: What formatting do Clinical Trial Forecast trial records use, and why do some keep every site location?**

Values are copied exactly. In the Clinical Trial Forecast skill from Anthropic's anthropics/life-sciences repository, dates stay as the registry gives them, either YYYY-MM-DD or YYYY-MM. Status keeps the registry's upper-case form, such as `RECRUITING` or `COMPLETED`. Phases are written as a list, for example `["PHASE2"]`.

Every site's facility, city and country is kept for trials that are recruiting, not yet recruiting, enrolling by invitation or active. The reason is that the competitive-landscape tables come from those site details.